**My repo has `budget_tokens` scattered all over. Can Claude help with the cleanup, ideally with a look-only pass first?**

Yes, the `/claude-api` command covers both steps of moving from extended thinking (fixed `budget_tokens`) to adaptive thinking. For the look-only pass, this prompt checks what would break and tells Claude to leave your code alone:

```text
/claude-api check what moving off extended thinking changes in this project, as https://platform.claude.com/docs/en/build-with-claude/extended-thinking/migration describes. Don't edit code.
```

When you're ready to migrate the existing project, use this one:

```text
/claude-api migrate from extended thinking to adaptive thinking in this project, as https://platform.claude.com/docs/en/build-with-claude/extended-thinking/migration describes
```

Afterward, run a sample of real requests and compare quality and latency before you shift traffic. Calls to Claude Haiku 4.5 and Claude Opus 4.5 should keep `budget_tokens`, because those models have only extended thinking.